Tone, reply length and amount of detail are hard to judge from a line like "Claude provides relevant information." A team planning a Claude customer support chatbot can get a feel for all three by scripting the conversation in full sentences, as it would appear to a customer. Anthropic's customer support agent guide offers this as a suggestion for the ideal interaction that a team drafts for its own use case: write the actual dialogue.